`isDesktopExtensionEnabled`, a Claude Desktop device key installed by a device management tool, turns off desktop extensions on a computer when set to `false`. To confirm it on a managed computer:

1. Quit Claude Desktop and open it again.
2. In a browser on that computer, open the **Extensions** page in **Settings** at https://claude.ai/desktop/settings/desktop/extensions.

Claude Desktop shows "Extensions are disabled on this device". If the organization uses **Block all desktop extensions** (Enterprise, beta), that message appears with or without the key, so generate a diagnostic report instead.